Topping up spend at a comic-book archive requires a manager's approval, which usually takes two days. The developer building its indexing service assumes a job that ran out of allowance will sit frozen until then.

That wait is risky in Claude Managed Agents. The index is built by a workflow run, the execution of an agent-written program that runs many agents (dynamic workflows, beta). When the session reaches its budget, open runs pause, but their lifetime keeps passing. A paused run can therefore end with `timeout_error` before anyone raises the budget.

The lifetime is 24 hours by default, or a different value that the agent sets, and no event reports which value the agent chose. The developer should alert the manager as soon as the session reports `idle` with `budget_reached`, so the budget is raised or removed while the run is still open.